**Why two divisions are enough: the geometry of Claude's coordinate mapping**

Let an uploaded image measure W by H pixels, and let Claude resize it to w by h before processing. A point (x, y) in Claude's answer is measured on the w-by-h image, from the top-left corner, with x growing rightward and y growing downward.

Claude also pads the image, which could in principle add an offset to every position. It does not, because the padding sits along the bottom and right edges and the origin stays where it was. With no offset to subtract, the inverse mapping is a linear scale on each axis:

- relative x = x / w
- relative y = y / h

The divisors are the resized dimensions, not the upload's dimensions and not the padded ones. In Python, once `resized_w` and `resized_h` hold w and h as computed from the upload size and the model's tier limits, the step is one line, preceded by a clamp:

```python
x = min(max(x, 0), resized_w)
y = min(max(y, 0), resized_h)
rel_x, rel_y = x / resized_w, y / resized_h
```

The clamp keeps both fractions within [0, 1]. Without it, a point a little past the edge gives a fraction above 1 or below 0, which maps outside the original.

Fractions carry no unit, so they transfer to any surface that shows the same content. Take a 1920x1080 image that a standard-resolution-tier model reduces to 1456x819. The point (728, 273) becomes (0.5, 1/3), which is (960, 360) on the original and (1920, 720) on a 3840x2160 scan of it. A HiDPI screen whose screenshot pixels differ from its logical coordinates needs one more division, by the display scale factor.